To hold a two-turn exchange with `claude-opus-5-6` from Python while uploading only the new message on turn two, set up an object once and feed it one user message per call. Setup makes no API request, and each call yields a regular message.

```python
client = anthropic.Anthropic()

thread = client.beta.messages.thread(
    model="claude-opus-5-6",
    max_tokens=1024,
    cache_control={"type": "ephemeral"},
    system="You are a support agent for Acme. Keep replies short.",
)
thread.send({"role": "user", "content": "Hi! I have a question about an order."})
second = thread.send(
    {"role": "user", "content": "How long does standard shipping usually take?"}
)
for block in second.content:
    if block.type == "text":
        print(block.text)
```

The object is the Anthropic SDK's helper for the beta message threads feature, and `thread.send` sends each turn.